The research computing engineer at a genomics core is building a shared Python environment for a group that is about to start analyzing tissue slides. Before installing anything, she wants to know which packages their notebooks will load at the top.

For the spatial transcriptomics workflows in the scvi-tools skill of Anthropic's bio-research plugin, the prerequisites are four imports: `scvi`, `scanpy` as `sc`, `squidpy` as `sq` and `numpy` as `np`. In those workflows, `scvi` supplies the DestVI, CondSCVI and resolVI models, `sc` reads the Visium and single-cell files and computes quality metrics, and `sq` draws the spatial plots. The prerequisite block also prints the installed scvi-tools version:

```python
import scvi
import scanpy as sc
import squidpy as sq
import numpy as np

print(f"scvi-tools version: {scvi.__version__}")
```

Running this cell in the new environment shows her whether all four libraries import.